Public contracts and purchase orders, government agencies near a given location, and signals from a user's saved digest workspaces are three further things that a seller to US state and local government can search from inside Claude. Paid plans are where contracts, nearby agencies and digest workspaces are offered. All three searches are features of Civic IQ, a Claude marketplace listing, and the digest workspaces are the ones the user has saved in Civic IQ.